A freelance developer keeps renaming her unit-conversion tool, hoping that a better name will stop the agent's failed attempts. Three names later, the errors continue.

The Claude Cookbook "Tool evaluation" notebook (September 10, 2025; Python, Anthropic SDK) helps separate naming problems from other ones. Its system prompt makes the agent write a critique inside `<feedback>` tags, commenting on tool names and on input parameters as separate points. In the sample report, the agent (the notebook's loop is set to `claude-sonnet-4-6`) consistently called the name "calculator" clear and descriptive. Its criticism went to the tool's `expression` parameter, which had no documentation of the syntax, operations and functions it supported.

She can run her own tasks through the notebook and read the Feedback entries. If they approve of the name and fault a parameter, the work is to document what that parameter accepts.